Listing plugin marketplaces, updating one's listing, and removing one are all possible by command in Claude Code, from a session or from the shell. Be careful with removal, because plugins installed from that marketplace can be uninstalled with it. In a session, type:

```text
/plugin marketplace list
/plugin marketplace update <name>
/plugin marketplace remove <name>
```

The shell forms are `claude plugin marketplace list`, `claude plugin marketplace update <name>`, and `claude plugin marketplace remove <name>`.